**Q: I just spotted that an admin deleted one of our Smart Reports templates. Did the reports we built from it disappear too?**

They didn't. Reports that were already started from a Smart Reports template are kept when the template is deleted. The template itself is gone for good, because the deletion is permanent.

Claude's Compliance API logs the deletion in the activity feed (`GET /v1/compliance/activities`) as `claude_insights_report_template_deleted`. The activity means that an organization admin permanently deleted one of the organization's templates for Smart Reports, which are aggregate analyses of organization usage over a date range. Its `template_id` field, with a value like "itpl_01HX...", tells you which template was removed.